Farid manages a design studio's tooling and wants to email everyone in one access group about a workshop. Before writing any code, he needs to know whether the membership data contains addresses or only opaque identifiers.

His studio is a Claude Enterprise organization, which the RBAC Groups API requires, so he can call the Claude API's List RBAC Group Members endpoint. In its example 200 response, a member in the `data` array looks like this:

```json
{
  "created_at": "2024-10-30T23:58:27.427722Z",
  "email": "user@example.com",
  "rbac_group_id": "rbac_group_012rppKaSVsmTo6NqRDXQXNF",
  "type": "rbac_group_member",
  "user_id": "user_01WxYzAbCdEfGhJkMnPqRsTu"
}
```

Five fields appear in that example: a `created_at` timestamp, the `email`, the `rbac_group_id`, a `type` whose value is "rbac_group_member", and the `user_id`. Farid can build his mailing list from the `email` value of each entry.